`CacheControl` appears at two levels in the Claude Go SDK. On an individual block, such as an `anthropic.TextBlockParam` in `System`, it puts the prompt cache marker on exactly that block. On `anthropic.MessageNewParams` itself, the top-level `CacheControl` field places the marker automatically on the last cacheable block of the Claude API request. The top-level field is an alternative to the block-level form, which looks like this:

```go
System: []anthropic.TextBlockParam{{
    Text:         longSystemPrompt,
    CacheControl: anthropic.NewCacheControlEphemeralParam(),
}},
```